**Non-lawyer here, no attorney review yet, and my AI use case is headed for approval. What do I get from use-case-triage instead?**

You get a 1-page brief to take to an attorney. When a non-lawyer user says that no attorney has reviewed a pending APPROVED result, the use-case-triage skill in the ai-governance-legal plugin (anthropics/claude-for-legal) directs Claude to write a summary with five parts:

- the use case and its scope;
- how it maps to the registry, the team's record of AI use cases and their classifications;
- the policies or red lines that it touches;
- what could go wrong in deployment;
- what to ask the attorney before green-lighting.

The approval itself is held until the user gives an explicit yes on attorney review.